**Fields of a `FederationIssuer` response**

A `FederationIssuer` response in the Claude API describes a registered external OIDC identity provider and has `type` set to `"federation_issuer"`. It includes `id`, `name`, `issuer_url`, `jwks`, `check_jti`, `max_jwt_lifetime_seconds` and `jwks_polling_disabled_at`. The timestamps are `created_at`, `updated_at` and `archived_at`, paired with `created_by_actor_id`, `updated_by_actor_id` and `archived_by_actor_id`. A nested `poll_status` object looks like this:

```json
{
  "consecutive_failures": 0,
  "last_fetched_at": "2019-12-27T18:11:19.117Z",
  "next_poll_at": "2019-12-27T18:11:19.117Z"
}
```